A warehouse worker taking night classes in accounting has a large assignment due Friday. He knows when his shifts and classes fall, but he cannot see where the hours for the assignment will come from, and he has no patience for filling in a form.

The Goony plugin for Claude, a weekly planner, asks only for a casual description. According to its marketplace listing, the user tells Claude what the week looks like the way they would text a friend. He might write that he works Monday to Wednesday, has class on Thursday, lifts twice a week and owes a big assignment on Friday.

From there, the listing says, Goony builds the plan. It adds his tasks and fixed events, splits the big assignment into study sessions, and fits those sessions around classes, work shifts, the gym and plans with friends.